To let Claude Code jump to TypeScript definitions and find references through a language server, you install a code intelligence plugin. That can be done from the desktop app, from the VS Code extension, or from a terminal. For the terminal, first launch Claude Code with `claude`. The install command is typed at Claude Code's own prompt:

```shell
/plugin install typescript-lsp@claude-plugins-official
```

This adds the TypeScript plugin from the official marketplace. Each developer who uses it also needs the language server binary for TypeScript.